Setting up Anthropic's oncall-kit has published time estimates per phase. Mine is the longest, at ~30–60 min of work by Claude and ~20 min of review by the human. Validate takes ~30 min, Interview ~15 min of questions, Install ~15 min of the human pasting routines, and Discover ~10 min. The estimate appears in a four-line briefing that also covers what happens, what changes and what the gate (the stop for human input) will ask. The `oncall-setup` skill requires that briefing ahead of any tool call in every phase, and a stop at the gate once the output is delivered.